Entries in `input_examples`, the sample inputs on a Claude API tool definition, should be validated against the tool's `input_schema` by the developer. The API usually answers an invalid example with a 400, but it does not do so in every case. One example of the gap is a schema that uses `pattern`, where the API may not perform the check.